A medical monitor is reviewing liver and clotting limits for a cancer study in which some patients have tumors that have spread to the liver. She wants to know whether the draft treats those patients differently.

It does when Claude follows the clinical-trial-protocol skill from Anthropic's GitHub repository anthropics/healthcare. The skill's "Laboratory Values for Inclusion" table, generated in Step 2 when the organ function criterion is complex, lists hepatic thresholds of total bilirubin ≤1.5 × ULN (upper limit of normal) and AST/ALT, two liver enzymes, ≤2.5 × ULN. If liver metastases are present, AST/ALT may be ≤5 × ULN. The coagulation thresholds are INR ≤1.5 and aPTT ≤1.5 × ULN, both measures of blood clotting. Other organ-specific parameters are added as relevant. The table belongs to a preliminary draft that is not medical, legal or regulatory advice.